**Q: Our retry logic might send the same `tool_addition` twice. Will Claude end up with duplicate tools or an error? And what happens when the name matches but the contents don't?**

A repeat is harmless. With the `inline-tools-2026-09-15` beta on the Claude API, a `tool_addition` block (sent in an appended `role: "system"` message) that names an existing tool has three possible outcomes:

- **Identical definition:** nothing changes, so resending it on a retry is safe.
- **Different definition**, such as a new description or `input_schema`: it replaces the tool from that message on.
- **Different type of tool under the same name:** the request fails with a 400.

So a name match lets you revise a tool, but it does not let you turn that name into another kind of tool.